# Migration guide: replacing `sessionRetentionHold` in Claude Desktop on 3P

The key `sessionRetentionHold` covered users whose idle sessions in Claude Desktop on third-party (3P) were to be kept. It is deprecated. The app stopped reading it at 12:00 PM Pacific Time on December 17, 2026, and deletes those users' idle sessions under whatever periods are set for them. Deleted sessions can't be recovered.

The replacement is to change the three retention periods for the same users, in the source that their devices get their configuration from:

- `chatSessionRetentionDays`
- `taskSessionRetentionDays`
- `codeSessionRetentionDays`

`coworkSessionRetentionDays` is the earlier name of the second key. Use it on a Claude apps gateway and for devices before Claude Desktop 19.28495.0. If your configuration has the earlier name, change the value under it, and if it has both names, change both values.

**Steps**

1. Work out who the hold covers. In a gateway's catch-all policy (`match: {}`), it also covers the users of every other policy that omits the key. In the organization-wide settings of the Enterprise Admin Console, it also covers the users of every per-group permission policy that omits it.
2. Change the three keys now. For those two broad placements, set all three to `3650` where the hold sits and in every policy that sets any of the three. No new policy or reordering is needed.
3. Wait for delivery. A running app picks up a server change at its next configuration check, every 10 minutes by default, and an MDM change once the profile arrives. No restart is required, but the old period can still delete sessions until then.
4. Remove `sessionRetentionHold` after the change has reached the devices of every covered user.

Other deletions continue, such as users deleting their own sessions.